At a coworking space operator, Claude handles room bookings through connected tools, sometimes requesting four actions in a single response. The developer wants to approve three harmless lookups and stop only the cancellation, and he drafts a reply format with a list of four answers.

Inference hooks, a Claude Enterprise feature, give him the checkpoint but with a coarser reply. When **Validate tool calls** is on, along with **Check prompts and tool calls** (on by default), the `tool_call` event fires for a response that contains tool calls, before any of them runs. His service, the AI security server, then returns a single verdict that covers every tool call in that response.

His logic should therefore examine all four calls and reach one decision. Returning `{"action": "allow"}` lets the whole group proceed, and a deny prompted by the cancellation applies to the three lookups too.